Keeping a contact book takes tools for adding, finding, changing and removing entries. An AI assistant can call `inkbox_contact_create`, `inkbox_contact_get`, `inkbox_contact_lookup`, `inkbox_contact_update` and `inkbox_contact_delete`, along with the listing tools `inkbox_contacts_list` and `inkbox_contact_rules_list`. For moving contacts out and in as vCards, it has `inkbox_contacts_vcard_export` and `inkbox_contacts_vcard_import`. These nine tools come with the Inkbox connector in the Claude marketplace.